**Q: Can a field name in a Zoom Meeting SDK Linux struct really change between versions, even just in capitalization?**

Yes. The Meeting SDK Linux scenarios guide in the partner-built Zoom plugin (anthropics/knowledge-work-plugins) lists struct field renames among the common breaking changes between SDK versions. Its example is a capitalization change: `withoutloginuserJoin` becoming `withoutLoginUserJoin`. The guide's own join code uses the first spelling:

```cpp
JoinParam join_param;
join_param.userType = SDK_UT_WITHOUT_LOGIN;
auto& params = join_param.param.withoutloginuserJoin;
```

Two mitigations are given for this kind of rename. You can use `#ifdef`, the preprocessor's conditional compilation directive, or you can simply update the code to the new field name.